The reconciliation method in the ad-manager skill of Anthropic's Small Business plugin has four steps. Claude pulls platform-reported results per campaign, then pulls CRM (customer relationship management) leads and closed deals with that source over the same dates. It shows both side by side, labeled by who reported them. Last, it gives the owner one number to steer by, cost per closed job from the CRM, and labels the platform figure as the optimistic bound.